**How to Prepare a Browser Login with the Denodo MCP Connector**

These steps cover what to check before using the Denodo MCP Connector, the extension that links Claude Desktop to a Denodo MCP Server, when the plan is to sign in through a browser.

1. **Check the server version.** The connector requires Denodo MCP Server v9, build 20260317 or later. Both parts of that requirement matter, so confirm the build number as well as the version.

2. **Confirm that the server is up.** The extension connects to a running server. The Denodo MCP Server has to be both running and accessible.

3. **Pick the authentication mode.** Three are supported: Basic Auth with username and password, an OAuth bearer token, and the OAuth Authorization Code flow. The browser login belongs to the third of these.

4. **Log in when the browser window opens.** In the OAuth Authorization Code flow, a browser window appears so that the user can sign in. For public clients, this flow uses PKCE, which stands for Proof Key for Code Exchange.

5. **Leave token refresh to the connector.** After the login, the connector handles token refresh silently from then on.

The server requirement in steps 1 and 2 is stated for the connector as a whole. A user who selects Basic Auth or the OAuth bearer token mode still needs v9, build 20260317 or later, running and accessible.